`docker compose up -d --force-recreate --no-deps tunnel-client` recreates the tunnel client of a Claude Enterprise MCP tunnel on Docker Compose, putting a newly stored connect token into use after a leak. Run it in the deployment directory, then read the log:

```bash
docker compose up -d --force-recreate --no-deps tunnel-client
docker compose logs tunnel-client
```

The log should show `relay authenticated` and contain no `at capacity` line. If either check fails, find the cause among the tunnel client errors.